The callback's URL, and any code from the callback, must never be pasted into an app that waits on Sign in with Claude (beta). Two further limits govern where sign-ins begin. Don't start one where the callback can't reach the starting device, as with a chatbot. Don't start one on a page that identifies a chatbot's or app's user from something a person can forward, such as a token in the page's URL or a code from the chatbot or app.